At a company that routes all model traffic through its own gateway, an internal-tools developer kills any agent session that shows no text for a few minutes. Some of those sessions were still alive, with the gateway holding the response open.

A Python Agent SDK host can spot this by enabling partial messages, which yields `StreamEvent` messages:

```python
from claude_agent_sdk import ClaudeAgentOptions

options = ClaudeAgentOptions(include_partial_messages=True)
```

When a gateway behind `ANTHROPIC_BASE_URL` keeps a response open with keep-alive pings, Claude Code's stream watchdog, which aborts responses whose body stops streaming, waits it out. During that wait the host continues to receive `ping` `StreamEvent` messages. The host should treat those frames as evidence of liveness and not time the session out on silence. Before Claude Code v2.1.257, the frames stopped 5 minutes after the last real stream event.